Before writing any code, a new hire on an infrastructure team wants to try listing the organization's Claude keys from her terminal, just to see what comes back and which headers to send.

A single curl command calls the Claude API's List API Keys endpoint (`GET /v1/organizations/api_keys`, a beta organization endpoint):

```bash
curl https://api.anthropic.com/v1/organizations/api_keys \
    -H 'anthropic-version: 2026-10-21' \
    -H "Authorization: Bearer $ANTHROPIC_API_KEY"
```

The command sends two headers. `Authorization` carries her key as a bearer token, read from the `ANTHROPIC_API_KEY` environment variable; the double quotes let the shell expand it. The `anthropic-version` header, set here to `2026-10-21`, is optional for this endpoint, so she could leave that line out. A successful call returns status 200 with a JSON page of keys.